A freelance growth consultant has just taken on a vitamin brand as a client and wants to explore its shoppers' shared purchase history in Claude. He asks what he must have in hand before anything will work.

Subtotal: For Brands, the plugin in the Claude marketplace that brings Subtotal's verified purchase data into Claude, requires a Subtotal account with an active plan. With that in place, setup has two steps: he signs in with his Subtotal dashboard credentials, and he chooses the team to connect. The choice of team matters, because the plugin's listing says that every answer is scoped to the user's own team's data and access settings. The listing, at claude.com/marketplace/plugins/subtotal, has an "Add to Claude" button that opens in a new tab.